**403 / "model not available" in Claude Code**

A 403 or "model not available" error on every request, after Claude Code has installed and authenticated, means that the account exists but lacks access to the model Claude Code is requesting. For an Enterprise seat, confirm that the seat is active in the organization's admin settings. On Bedrock or Vertex, confirm that the specific Claude model is enabled in that region or project. As a quick workaround, run `/model` and select a model you know you can access.